BlackLine Systems, the agentic finance and accounting platform powered by Claude, is available to buy through the Claude Marketplace. An organization that already has an Anthropic commitment can apply that commitment to it. The marketplace listing invites buyers to contact the team to find the right path for their organization.